After pasting a new block into his settings file, Darnell, a backend developer, is unsure whether Claude Code picked up the automatic command he just added. His current method is to trigger edits and guess from the results.

Claude Code has a more direct check. The block he added is a hook, a command that runs at a specific point in Claude Code's lifecycle, and the `/hooks` command inside Claude Code opens a list of the configured hooks. If the new hook appears there, Claude Code has it.

The list is read-only, so `/hooks` is for viewing and cannot be used to add or change a hook. Hooks are configured by editing `settings.json` directly. When Darnell wants to adjust the event, the matcher that selects tools, or the command, he makes the change in `settings.json` and then runs `/hooks` again to look.